**Q: Claude Code won't start on my work laptop. I have an API key set up and it works on my personal machine, so why am I being refused?**

Your organization's managed settings probably require a sign-in. Claude Code refuses to start when managed settings contain `forceLoginMethod` or `forceLoginOrgUUID` and an API key, a token or an `apiKeyHelper` is configured. In that setup, the configured credential is what triggers the refusal.

Version 2.1.284 (September 28, 2026) improved this startup message. It names the credential in use, says where that credential is set, and explains how to remove it. On 2.1.284 or later, follow those removal steps, then sign in as your managed settings require.